The path prefix of a Google Cloud service account key, used through Claude Code's self-hosted Agent Proxy, has two requirements: it must name the bucket or project, and it must end in `/`. Uploads need a prefix of their own. For a Cloud Storage bucket, the two prefixes look like this:

```
/storage/v1/b/<bucket>/
/upload/storage/v1/b/<bucket>/
```

The first is an ordinary prefix and the second covers uploads. A prefix does not limit the data that a BigQuery job reaches.